`GET /v1/compliance/apps/sessions/local`, the local session list in the Claude Enterprise Compliance API, returns metadata without transcript content for every linked organization your key can read. It lacks the organization and user filters of the remote list. Narrow it by time with `created_at.gte`, `created_at.gt`, `created_at.lt`, and `created_at.lte`, each an RFC 3339 timestamp with a mandatory UTC offset. With both bounds supplied, the upper must fall after the lower, or equal it when pairing `created_at.gte` with `created_at.lte`; otherwise the result is 400 Bad Request.